**`config/mcp-proxy.yaml` and `config/tunnel-client.yaml` both list each route**

These two files share the route definitions of a Claude Enterprise MCP tunnel on Docker Compose. The proxy config holds each route's name and URL under `routes`, and the tunnel client config repeats just the name under `servers`. For another install of an existing tunnel, use the same routes.

```yaml
# config/mcp-proxy.yaml
routes:
  docs: http://docs-mcp.example.corp:8080
```

```yaml
# config/tunnel-client.yaml
servers:
  - name: docs
```